A developer who wants to add video, image or audio generation to a project by way of Runway can get integration guidance from a plugin in the Claude marketplace on claude.com. The guidance addresses both the Runway API and the official SDKs, the software development kits that Runway provides. The plugin that offers it is listed under the name Runway Dev.